`rbac_group_id`, `rbac_group_name` and `user_id` are optional fields in rows from Get Chat Project Usage, the beta Claude API endpoint `GET /v1/organizations/analytics/apps/chat/projects` (Claude Enterprise plan, `read:analytics` scope). `rbac_group_id`, a tagged identifier like `rbac_group_...`, is present only when the request used `group_by[]=rbac_group_id`. `user_id` is present only when the request used `group_by[]=user_id`. `rbac_group_name` is the group's display name, and it is null if the group was deleted or its name could not be resolved; `rbac_group_id` remains the stable key.